`recording.started`, `recording.stopped`, `recording.paused`, `recording.resumed`, `recording.completed`, `recording.trashed` and `recording.deleted` are the seven recording events in the webhooks reference of the Zoom plugin, a partner-built Claude plugin in anthropics/knowledge-work-plugins. They are webhook events, messages that Zoom sends when an action happens. The first four report a recording starting, stopping, pausing or resuming, and the last three report it being ready for download, trashed or permanently deleted.